**GPLv3 section 3: Protecting Users' Legal Rights From Anti-Circumvention Law**

Section 3 of the GNU General Public License v3.0 says that no covered work (the licensed Program or a work based on it) shall be deemed part of an effective technological measure under laws fulfilling article 11 of the WIPO copyright treaty adopted on 20 December 1996, or under similar laws. Anyone who conveys a covered work waives any legal power to forbid circumvention of technological measures, to the extent that the circumvention is effected by exercising rights under the license. The anthropics/skills repository reproduces this license in THIRD_PARTY_NOTICES.md for FFmpeg 7.0.2.